**Choosing between subagents and agent teams in Claude Code**

Subagents and agent teams both parallelize work in Claude Code, but they suit different jobs. Subagents fit quick, focused tasks where only the result matters, and their token cost is lower because results are summarized back to the main context. Agent teams, which are experimental, fit complex work where teammates need to share findings, challenge each other, and coordinate on their own. Their token cost is higher because every teammate is a separate Claude instance.